# Worked example: an illustrator rates a book cover

An illustrator is doing "Your Work Through the Lens," the exercise from the Creative Value Lens lesson in Claude Academy's course AI Fluency for Creative Work. The exercise calls for three real pieces of one's own work, each rated for Expression, Connection, and Distinctiveness. This example follows one of her three pieces, a cover for a novel set in a fishing town.

**Expression.** This dimension is the experience the work produces. Her first note says, "Covers create mood." That sentence describes covers as a category, and the exercise wants reasons specific to the piece. She rewrites it: "The empty harbor and low horizon make the viewer feel that someone is being waited for."

**Connection.** Here she considers the relationship the work facilitates. She writes that readers from coastal towns have told her they recognize the boats.

**Distinctiveness.** The lens defines this as what makes a work unlike any other. She points to the title lettering, which she drew from knotted rope, and notes that the color palette is fairly ordinary.

Once all three pieces are rated, two tasks remain.

**One mismatch.** She looks for a gap between what she values and what her audience or market values. She prizes the rope lettering, while her publisher cares more that the cover's mood comes across at a glance.

**One trade-off.** She rehearses a case where pushing one dimension harder costs another. Making the lettering stranger would raise Distinctiveness, but it could draw the eye away from the quiet harbor and weaken Expression.